**Shared database rule for hosted MCP servers**

A shared database is where a hosted MCP (Model Context Protocol) server that uses handles should save what its tools create. A handle is an ID that Claude passes back so the server can find a saved record. Memory is unsuitable for two reasons. Anything the server keeps in memory is lost when it restarts. And when several copies of the server run to serve more people, the next tool call might go to a different copy that doesn't have the record. One database that all copies share avoids both problems.